# Troubleshooting 1M context entries in Claude Desktop on 3P

These problems involve the fields of entries in `inferenceModels`, the key that lists the picker's models in Claude Desktop on third-party (3P).

## Requests from the entry ending in 1M fail at the provider

`supports1m: true` creates a second picker entry, named with a trailing **1M** and captioned **1M context window**. When the deployment doesn't accept 1M-token requests for that model, requests from that entry fail. Remove the field unless the deployment accepts them.

## A session assumes only 200K tokens

On any provider, a chat, task, or Code session on an entry without `supports1m` assumes a 200K-token window in two cases. One is an ID for a model with no native 1M context window, such as `us.anthropic.claude-opus-4-6-v1`. The other is an unrecognized ID, such as a gateway routing alias, whose entry has no `behavesAs` field naming the Claude model behind it. If your deployment accepts 1M-token requests for the model, you can set a larger context window for it.

## The model appears twice, and users should start on 1M

Add `prefer1m: true` beside `supports1m: true`. The picker then shows one entry, and new conversations with the model use the 1M window:

```json
{
  "inferenceModels": [
    {
      "name": "us.anthropic.claude-opus-4-6-v1",
      "supports1m": true,
      "prefer1m": true
    }
  ]
}
```

Use this only where the deployment accepts 1M-token requests for that model. To get the same result on every entry that sets `supports1m`, set `modelPrefer1mContext` to `true`. That key also covers every model that a gateway marks as supporting 1M when model discovery fills the picker from the gateway.